Deepa is training two new coordinators at a hotel group's people office and wants a short cheat sheet of the tasks that they can start deliberately by typing something, as opposed to asking a loose question. In Anthropic's HR Plugin, a people operations plugin for Cowork that also works in Claude Code, those tasks are slash commands: explicit workflows that the user invokes. There are six of them:

- `/draft-offer` drafts an offer letter.
- `/onboarding` generates an onboarding checklist and first-week plan.
- `/performance-review` structures a performance review.
- `/policy-lookup` finds and explains company policies.
- `/comp-analysis` analyzes compensation data.
- `/people-report` generates headcount, attrition, diversity or org health reports.

Deepa's sheet should distinguish these from the plugin's skills, which are domain knowledge that Claude uses automatically when relevant. All six commands work standalone when the user provides context and details, and they gain more with MCP connectors.